A product manager at a market-research firm gives the same question to one large-model agent and to a planner with cheap helpers. The lone agent costs less, and she nearly drops the team. Her test of the orchestrator pattern in Claude Managed Agents (beta API) compared two different products. The Claude Cookbook authors observed that a solo frontier agent left to its own judgment reads far less, using one source per fact, and comes in cheaper than the team at lower rigor. The two arms should be compared only with the verification standard held fixed. The cookbook's solo control gets the standard in its system prompt, which includes these lines:

```text
For EVERY fact you report, verify it from at least two independent
fetches (the authoritative page plus one corroborating source), and
re-fetch when two sources disagree.
```